# Review: an alert rule that misses most Office scripts

An administrator receives Claude for M365 traces (Excel, PowerPoint, Word, Outlook) in a custom OpenTelemetry collector, an option for Claude Enterprise organizations and for direct-provider deployments on Amazon Bedrock, Google Cloud Vertex AI, Microsoft Foundry, or an LLM gateway. The goal is a list of every script Claude ran and a count of declined approvals. The draft conditions, in pseudocode, are:

```text
scripts:  span agent.tool_execution where tool.accept_decision = auto_accept
declines: span agent.tool_execution where tool.success = false
```

**Comment 1: the script condition is too narrow.** Scripts run through the tool `execute_office_js`, one of six tools that start without being held for approval. Those six are usually labeled `deferred` in "Ask before edits" and "Accept all edits" mode, even when a script only reads, and usually get `auto_accept` under "Skip all permissions". A filter on `auto_accept` alone misses every script from the first two modes. Matching the tool name catches them all, including those that changed the document:

```text
scripts:  span agent.tool_execution where tool_name = execute_office_js
```

**Comment 2: declines take two shapes.** When the user turns down a card while a `deferred` tool is running, the span usually closes with `tool.success` `false` and `tool.error_type` `user_rejected`. Adding that error type separates refusals from other failures.

The second shape escapes the rule completely. `update_instructions`, which changes the user's saved instructions, and `update_setting`, which changes a setting such as web search, are `auto_accept` tools that can ask mid-run. A declined change there leaves `tool.success` at `true`, and the outcome has to be read from `tool.output`.